A furniture retailer lets Claude check order status from Slack, and the operations team wants to relabel the stored order-system login and adjust which addresses it reaches. The developer's draft script resends every field, fearing that omitted ones get wiped.

The login is a credential in a Claude Tag Bundle, which holds secrets for outside services so that Claude can work with them from Slack. The Claude Tag API (beta, Claude Enterprise organizations only) updates a credential to rotate its secret or to change its name, hosts, or paths. Omitted fields keep their values, so a rename needs only the new name. Lists follow a different rule: a list in the request replaces the stored one. To keep two existing hosts while adding a third, the developer sends all three, and adding a host also requires sending the secret.